# Worked example: adapting the Claude Agent SDK Hello World demo

Priya wants an agent that drafts a notes file and reports back in plain text. She chooses the Claude Agent SDK because it builds autonomous agents from code. Under the hood, it spawns a Claude Code CLI subprocess and exchanges data with it over stdin and stdout. Her starting point is the TypeScript Hello World demo from `anthropics/claude-agent-sdk-demos`.

She installs its dependencies first.

```bash
npm install @anthropic-ai/claude-agent-sdk typescript @types/node tsx zod
```

Next she limits the agent through two options of `query()`. The `maxTurns` option is the most conversation turns allowed, and she lowers it from the demo's stated default of 100. The `allowedTools` array names the tools the agent can use.

```typescript
options: {
  maxTurns: 10,
  allowedTools: ["Read", "Write", "Edit"]
}
```

A `PreToolUse` hook, which runs before a tool call executes, gives her a place to approve writes. Her first version allows every matched call.

```typescript
hooks: {
  PreToolUse: [
    {
      matcher: "Write|Edit|MultiEdit",
      hooks: [
        async (input: any): Promise<HookJSONOutput> => {
          return { continue: true };
        }
      ]
    }
  ]
}
```

When she adds validation later, a rejected call will return `{ decision: 'block', stopReason: '...', continue: false }`.

Inside the loop over the messages from `query()`, she prints only Claude's words. The code tests for an assistant message and then locates its text block.

```typescript
if (message.type === 'assistant' && message.message) {
  const textContent = message.message.content.find((c: any) => c.type === 'text');
  if (textContent && 'text' in textContent) {
    console.log(textContent.text);
  }
}
```

With her edits saved, she starts the program.

```bash
npx tsx hello-world.ts
```